When a proposed major change to the Model Context Protocol (MCP) is ready for the Core Maintainers to review it formally, the Specification Enhancement Proposal (SEP) that describes the change carries the status In-Review. Someone who sees this label on a SEP can read it as readiness for formal review. It does not mean that the proposal was approved or turned down, since those outcomes have their own statuses, Accepted and Rejected.